**Can someone give me the simplest possible request for pulling our org's skill usage numbers, and tell me what access I need?**

Call the Get Skill Usage endpoint with a GET request and two headers:

```bash
curl https://api.anthropic.com/v1/organizations/analytics/skills \
    -H 'anthropic-version: 2026-10-21' \
    -H "Authorization: Bearer $ANTHROPIC_API_KEY"
```

Two conditions apply. Your organization must be on a Claude Enterprise plan, and the API key stored in `ANTHROPIC_API_KEY` must have the `read:analytics` scope. The key travels as a bearer token in the `Authorization` header, while `anthropic-version` is set to `2026-10-21`. A successful response contains a `data` array of per-skill rows sorted by skill name, plus a `next_page` cursor that is null when there are no more results.